**Q: Do I really need the `import.meta.url` dance just to read a PNG for Claude? I always launch the script from the folder the picture is in.**

No. When ESM (ES module) TypeScript code loads a file for a Claude API request and the file is located relative to the current working directory, the bare relative path is enough:

```typescript
import fs from "fs";

const imageData = fs.readFileSync("./sample.png").toString("base64");
```

Deriving a directory with `path.dirname(fileURLToPath(import.meta.url))` is for the other case, where the path is relative to the script file itself. In either case, stay away from `__dirname` and `__filename`: they are undefined in ES modules, and using them throws a `ReferenceError` at runtime.